**Canvas connector settings modal in Claude for Education**

The Canvas settings modal pops up when a Claude for Education administrator clicks "Enable" on Canvas in Organization settings > Connectors. It requires three values to enable the Claude LTI integration:

- **Canvas Domain**
- **Client ID**
- **Deployment ID**

Once these are entered, the administrator clicks "Save Changes," and the integration should then show as enabled.